Jonas leads an engineering review group and wants only the code that people produced as artifacts in Claude chats routed to his queue. His stopgap was to guess from titles, which was unreliable.

A better signal is in the Claude API compliance endpoint `GET /v1/compliance/apps/artifacts/{artifact_version_id}`, which returns metadata for an artifact version. Its `artifact_type` field holds a MIME-like type, meaning a label written in the style of a media type, such as `application/vnd.ant.code`. His router can compare the field with that value.

The field is declared as a string or null, so a response may carry no type at all. Jonas's routing logic needs a branch for a null `artifact_type` instead of assuming that a string is always present.